A tech lead reviewing a pull request for a music lesson app finds three things she dislikes. Event listeners are scattered across many screens, results from the video library are read loosely, and an advanced feature is called with no test of whether it is available.

Each finding matches a piece of advice in the Zoom plugin's architecture guide for the Zoom Video SDK React Native wrapper. The Zoom plugin is a partner-built Claude plugin, and helpers are the wrapper's modules, such as audio, recording and annotation. The guide recommends:

- Centralizing event handling logic.
- Treating helper return codes as versioned contracts.
- Guarding advanced helpers behind capability checks where possible.

Her review comments can follow the same order: centralize the event handling, handle return codes as contracts tied to a version, and add a capability check before the advanced call where one is possible.